What a Plugin version contains and who created it both appear in the JSON that the Plugins API (Claude Enterprise organizations only) returns from Get Plugin Version. In an example response, a skill shows up as an array entry with `name` "review-pr", `type` "skill" and a `description`; that array is `components`. The creator shows up with `type` "user_actor", a `user_id` and an `email_address`, in the object named `created_by`.

```json
"created_by": {
  "email_address": "user@example.com",
  "type": "user_actor",
  "user_id": "user_01WxYzAbCdEfGhJkMnPqRsTu"
}
```